"If I ask an assistant to tidy up time entries, could it change my associate's records along with mine?" A litigation partner puts this question to a colleague after adding the PointOne connector to Claude. PointOne is the timekeeping and billing-compliance platform that their law firm uses.

According to PointOne's listing in the Claude marketplace, all actions taken through the connector remain subject to four limits: the user's permissions, firm settings, ownership restrictions, and ethical walls (barriers that keep certain people apart from certain matters). Claude works in the signed-in user's PointOne workspace, so those limits apply to everything from finding a matter to submitting eligible entries for billing. On the partner's specific worry, the listing says that users create, update, and archive their own time entries, and ownership restrictions continue to apply when the request goes through Claude.